**Can I leave `thinking` and `effort` out of my Python pre-warm request, since nothing gets generated?**

Send the same values that your real traffic sends. Both settings are rendered into the prompt, so a pre-warm with different ones can write a cache entry that real requests never hit. This Claude API prompt cache pre-warm uses the Python SDK and Claude Opus 5.6:

```python
client.messages.create(
    model="claude-opus-5-6",
    max_tokens=0,
    thinking={"type": "adaptive"},
    output_config={"effort": "high"},
    system=[{
        "type": "text",
        "text": SYSTEM_PROMPT,
        "cache_control": {"type": "ephemeral"},
    }],
    messages=[{"role": "user", "content": "warmup"}],
)
```

The adaptive thinking and `"high"` effort shown are example values, so swap in your own. `SYSTEM_PROMPT` is the prompt shared with real requests. Note that `max_tokens: 0` rejects `thinking.type: "enabled"` with an `invalid_request_error`.